Claude Fable 5 is the model that JetBrains CTO Vladislav Tankov said you go to when you really need good reasoning, almost need a partner, and are not sure yourself how to do the thing. He contrasted it with Opus, which he described, without naming a version, as a workhorse you can be very sure will do the work. His example, given to Anthropic in August 2026, was a rich text editor component that Claude Fable 5 "almost one-shotted" for a tech lead after JetBrains had attempted it a few times over the years.